Code that consumes server-sent events through Anthropic's Python SDK can receive events with names the client itself does not recognize. The client started yielding such events on 2026-10-20. This client-level change shipped in version 1.16.0, the same release that made User Profiles generally available.